**I want a person to sign off before certain tools run. My old code used a `canUseTool` callback. Is there something similar in Claude Managed Agents?**

Yes, a `permission_policy` that you set per tool. In Claude Managed Agents (beta), it takes over from the Claude Agent SDK's `permissionMode` and `canUseTool` (`permission_mode` and `can_use_tool` in Python). It accepts `always_allow`, `always_ask` or `auto`. When a call pauses for your approval, your client responds by sending a `user.tool_confirmation` event. To review every call to a built-in tool, pick `always_ask`. Be careful with `auto`: the server evaluates each call, and a call that it judges safe runs without ever reaching your client. Java and PHP spell the field `permissionPolicy`, while C# and Go use `PermissionPolicy`.